**Security tier, subagents and manifest for a Managed Agent template**

To learn the security tier and handoff notes of a named agent in anthropics/financial-services, read the `README.md` in that agent's cookbook directory. The same directory holds `steering-examples.json`, the depth-1 leaf workers in `subagents/*.yaml`, and `agent.yaml`. That last file takes its system prompt and skills by reference to the agent's plugin at `../../plugins/agent-plugins/<slug>/...`. Every named agent gets one such directory, and they are all collected under `managed-agent-cookbooks/`.